Verifying what Claude reports about a journal's AI policy is easier when every answer arrives with three parts: a single-sentence reply, the exact supporting quote, and the heading under which that quote sits. For questions the policy leaves open, Claude is told to state that plainly and to name another document that might hold the answer. Scientists practice this request in lesson 21 of Claude Academy's beta course AI Fluency for Scientists.